# Worked example: answering a `cache_control` question in claude-cookbooks

Suppose a developer opens an issue in Anthropic's claude-cookbooks GitHub repository asking why the `cache_control` parameter is needed. A maintainer runs the `review-issue` command, defined in `.claude/commands/review-issue.md`, which instructs Claude to classify the issue and draft a reply for the maintainer's approval. This issue counts as a Question, the type for asking about usage or API behavior or seeking clarification. The command's example Question Response is built around this sample case:

```
Hi @username!

The `cache_control` parameter is needed because... [explanation]

For more details, check out the [prompt caching documentation](https://docs.claude.com/en/docs/build-with-claude/prompt-caching).

If you have follow-up questions, our [Discord](https://anthropic.com/discord) is a great place for discussion!
```

After the greeting, the template has three parts. An explanation comes first, with `[explanation]` left as a placeholder to fill in. Next is a link to the prompt caching documentation for more details. The last line sends follow-up questions to the Discord at https://anthropic.com/discord.

That shape matches the command's Response Tone Guidelines. One of them tells Claude to link to resources instead of explaining everything inline, and here the documentation link carries the detail. Another says, "Don't over-explain or be overly apologetic", and the template contains no apology. The overall register the guidelines ask for is professional, friendly and concise.

The guidelines also tell Claude to thank contributors for their engagement. This template uses a simple greeting, while the command's bug report and proposal decline templates each open with explicit thanks.